Token expiration windows, connection pooling limits and idempotency requirements are common culprits that, Anthropic says, Claude outlines when asked about an API's failure scenarios ahead of implementation. The suggested method is to ask what triggers timeouts, rate limiting or authentication failures, with a question such as "What could break with this payment API during high traffic?" The aim is a focused set of issues to prevent. This advice for Claude.ai is given in "How to integrate APIs seamlessly," dated October 27, 2025.